**Self-check: who keeps a Claude conversation on the answering model?**

On Claude Platform, a request that one Claude model declines can be answered by another, called the fallback model. The three setups below all start on Claude Fable 5, whose permitted fallback models are `claude-opus-5` and `claude-opus-4-8`. In each, Claude Fable 5 refuses and Claude Opus 5 answers. Name what holds the next turn on Claude Opus 5.

**Setup A.** The application uses server-side fallback.

**Setup B.** The application uses client-side fallback.

**Setup C.** The team wrote its own retry and uses neither.

**Answers**

*A: sticky routing.* Server-side fallback uses it so that turns following a fallback stay with the model that gave the answer.

*B: fallback state.* Client-side fallback consults this state to keep the later turns of the conversation on the model that answered the refused request.

*C: the team's code.* A hand-written retry detects the refusal, sends the request to a second model, and then carries the conversation on with that second model. Here that means later requests set `model` to `claude-opus-5`, or that model's ID on the team's platform.

**Follow-up question.** A colleague claims that only server-side fallback keeps later turns in place. Is that right?

It is not. The two kinds of fallback share the outcome and differ in mechanism, with sticky routing on the server side and fallback state on the client side.

**Second follow-up.** In which setup does the developer decide what happens to earlier `thinking` and `redacted_thinking` blocks?

Only in C, since A and B handle them. If the retry sends a token to redeem fallback credit, the blocks go unchanged, because removing them fails the match. With no token, they can stay or be removed, and they should stay when the fallback model can read them.